**Q: I assumed a Claude Code code intelligence plugin ships its own type checker. Is that how it works?**

No, the plugin is a connector. It links Claude Code to a language server for a single language over the Language Server Protocol (LSP). The plugin gives Claude Code two pieces of information: the command that launches the language server and the file extensions that the server handles.

The language server is a separate binary that you install on your machine yourself. For example, the `gopls-lsp` plugin connects Claude Code to the `gopls` binary for Go, and `pyright-lsp` connects it to `pyright-langserver` for Python. You need both the plugin and its binary, and the pair works in terminal sessions but not in cloud sessions.